`stop_reason: "refusal"` marks a Claude API response that ended in a refusal. Some refusals are billed, so the value matters in a cost profile. When a meaningful share of an application's responses end this way, the spend on them should be sized as its own line item. Token counts alone do not show this cost.